Marisol runs a cleaning company with crews spread across three cities. Her team already uses Hubstaff, and she wonders whether she can bring that workforce information into her conversations with Claude instead of switching between windows all day.

Hubstaff has a listing in the Claude marketplace, at claude.com/marketplace/plugins/hubstaff. The listing carries the tagline "AI-ready workforce insights" and offers an "Add to Claude" link, which opens in a new tab. To connect the two, Marisol goes to that address and selects "Add to Claude."

What she would be adding is described on the listing as the Hubstaff MCP server, which the listing says enables AI tools to understand and work with workforce data in real time.